**Worked example: a day of requests at an API reseller using Linked billing**

A company resells Claude API access and uses Linked billing (beta) so that a customer, a design studio, pays Anthropic for its own usage. Because the company resells access, it sent `"access_type": "passthrough"` when creating the studio's user profile; without `access_type`, it would have created an `application` profile. The studio approved the company's OAuth app, which linked the studio's Claude organization to that profile. The company also has older profiles for individual designers.

Two requests come from the same designer.

| | Project work | Free trial of a new feature |
| --- | --- | --- |
| Who pays | The studio | The company |
| Profile ID sent | The studio's profile | The designer's own profile |
| `billing_policy` | `bill_to` is `"user_profile"` | Left out |
| Beta header `user-profiles-billing-2026-10-01` | Required | Optional |

The studio pays for the project request, so it names the studio's profile. The company wants Anthropic to know which designer sent it, so it adds an opaque value such as `d-48213` in `metadata.user_id`. The designer's name, email address, and phone number are never valid choices there.

For the trial request the company pays, so it may keep using the designer's profile ID. Setting `bill_to` to `"self"` would also work and would need the beta header. If Anthropic had limited the company's organization to billing customers, the Claude API would refuse self-paid requests with `linked_billing_required`.

Neither response reveals the payer. The company therefore logs the project request itself when it sends it with `bill_to: "user_profile"`.